**Q: I've shipped plenty of integrations by hand. What do I gain as a developer by adopting MCP?**

Less development time and less complexity. That is the benefit MCP (Model Context Protocol) offers developers, and it applies in two situations: when you are building an AI application or agent, and when you are integrating with one. So it helps whether you own the agent or own the system that an agent needs to reach. MCP is an open-source standard that gives AI applications and external systems a standardized way to connect, which is the work your hand-written integrations have been doing.